**Controlling the combined Claude tab from the console**

Organizations that manage Claude Desktop on third-party platforms (3P) through the Enterprise Admin Console control the combined chat-and-task tab from the console, whereas MDM and bootstrap server deployments use the `desktopHome` key. The path starts in **Organization settings**, continues to **Desktop 3P** and its **Capabilities** page, and ends at **Allowed surfaces**, which contains the switch labeled **Unified Claude**.